On Tuesday a teacher worked through a unit plan with Claude in Google Docs on the classroom desktop. That evening he opened the same plan on his laptop and found an empty conversation. A duplicate he made for next term showed nothing either.

This is how chat history works in Claude for Google Workspace, the beta sidebar in Google Docs, Sheets, and Slides. Conversations are stored locally in the browser and kept per file. They come back when he reopens Claude in that file in the same browser. They do not sync across devices or browsers, and a copy of a file starts fresh. To continue Tuesday's conversation, he opens the original plan in the desktop's browser. To wipe the history, he clears it from Settings in the sidebar.